Five days passed before anyone at a community-forum moderation company noticed a flagged-conversation file waiting for review. The on-call lead wants to be notified whenever one arrives. The company serves Claude to forum operators through Amazon Bedrock with Enterprise Frontier Safeguards (EFS), which keeps retained prompts and responses in storage the customer controls.

The file was a Safety Case, created when automated review finds possible misuse. Where general EFS guidance for Claude Platform describes alerts for new Cases, Bedrock uses S3 event notifications. They fit because Cases on Bedrock come only as files, which appear in the bucket under `review-cases/`.

Prompt alerts protect a deadline: whoever holds the bucket should save a response within 7 calendar days of a Case's arrival. If an end customer's Cases go unanswered and Anthropic can't reach the platform, that customer might lose access to the models that EFS covers.